**If I take a role away in Keycloak, the token request fails, right?**

*That's how I planned to lock a self-hosted Claude Managed Agents agent out of one scope.*

No. Keycloak still issues a token to an agent that lacks a role. The only things that stop such a token are the MCP server's audience and scope checks, so its owner has to set those up as part of accepting workload authorization grants from the deployment.

The role removal test shows whether they're working. Give a test agent's user the role of every scope, remove one role, and call a tool that needs it in a new session, with a vault credential that has every scope. The session's deployment log must contain `did not accept`. Restore the role, confirm that the call works, and delete the test user afterward.